**Correcting a saved policy after it changes**

Policies move, and an answer that a team saved for a Slack channel can fall out of date while people keep asking about it. Fixing it takes two steps inside the channel: have Claude report what is saved, then tell Claude to update the entry that holds the old policy. The saved entries live in what Claude Tag calls channel memory, and the message that brings them up is:

```text
@Claude what do you remember about this channel?
```